**Tried `anthropic.messages.toolRunner` in TypeScript. Wrong path? And how do I get Claude's answer out of it?**

Yes, the path is missing a segment. In the Anthropic TypeScript SDK the tool runner sits under `beta.messages`, so the method is `anthropic.beta.messages.toolRunner()`. The runner feeds the model's generated inputs to your tools and returns their results to the model. Put `await` in front of the call and the value you receive is the final message, whose output is in its `content` property.

```typescript
const anthropic = new Anthropic();

const finalMessage = await anthropic.beta.messages.toolRunner({
  model: "claude-opus-5-6",
  max_tokens: 1000,
  messages: [{ role: "user", content: "What is the weather in San Francisco?" }],
  tools: [weatherTool]
});

console.log(finalMessage.content);
```

Here `weatherTool` stands for a tool defined earlier with the `betaZodTool` helper.